**Q: I heard that Anthropic has a maturity model for investment firms using AI. Am I right that it has four levels?**

Yes, there are four. The AI maturity curve in Anthropic's guide "The AI Investment Firm" runs in this order:

1. Individual tasks
2. Team workflows
3. Department KPIs (key performance indicators)
4. Core business processes

At the bottom, people prompt Claude on single tasks. At the top, Claude runs a process while a person reviews the exceptions and approves the results before they are acted on. The model has two purposes: to show a firm where it stands today, and to show what the firm needs to do to get to the next level.